**Structured outputs should just work on Claude Fable 5.2 if they work on Opus, shouldn't they?**

Not always, and there are two things to check. The first is schema complexity limits, which are lower on Claude Fable 5.2 than on Claude Opus 5.6. Fable 5.2 allows 20 strict tools where Opus 5.6 allows 256, for example, and a request over a limit returns a 400 error.

The second is customer-managed encryption keys (CMEK). In an organization that uses CMEK, Claude Opus 5.5 supports structured outputs and Claude Fable 5.2 doesn't. For requests you move in such an organization, remove `strict: true` and `output_config.format`, and validate the model's output in your own code.